Programmatic management on `platform.claude.com` starts with having an organization: someone on an individual Claude Console account is unable to create an Admin API key and must set up an organization to use the Admin API. Once the organization exists, there are two credentials to pick from, both organization-wide in reach. One is a token that carries the `org:admin` scope, and the other is a Console Admin API key.